**Custom containers for Claude Code**

A custom container is any Docker or OCI container image in which you choose to run Claude Code. You supply the network policies, the mounted volumes, and the seccomp profiles yourself, and the container isolates the full development environment. Setup effort is medium to high. Among the ways to isolate Claude Code, the custom container is the most common path for organizations that already have container infrastructure or CI runners.